**Q: Getting a 400 when I save a Managed Agents agent with `"inference_geo": "global"`. That's a valid value, so why?**

Being a valid value isn't enough, because your workspace must also allow it. In Claude Managed Agents (beta header `managed-agents-2026-04-01`), an agent's `inference_geo` must be a member of the workspace's `allowed_inference_geos`, unless that field is the literal `"unrestricted"`. Any other value returns a 400 when the agent is saved.

Check the workspace's `data_residency` block on the Admin API, where `allowed_inference_geos` is defined. If the list contains only `"us"`, then `"global"` is rejected even though `inference_geo` accepts both `"global"` and `"us"` in general. Pin the agent to a geography that the list includes.